**Can the list's timestamp decide whether to skip a download?**

To save requests, a grocery cooperative's exporter skips any Cowork transcript whose listed last-activity time matches the one it saved earlier. Now and then, a conversation that someone was still typing in turns out to be missing its ending.

On the Compliance API's local session list (`GET /v1/compliance/apps/sessions/local`, Claude Enterprise only), `updated_at` is a lower bound. For a session that is still active at a page boundary, or at the upper end of a `created_at` window, it can momentarily trail the true last activity. An unchanged value in the list therefore does not prove that the session is unchanged.

Two endpoints always reflect the exact latest retained call:

- `GET /v1/compliance/apps/sessions/local/{session_id}`
- `GET /v1/compliance/apps/sessions/local/{session_id}/messages`

The exporter should re-fetch the transcript of each session that its poll returns, or check the single-session endpoint before skipping one.